A platform administrator at an online travel company has tested the team's Claude Code workflows on Opus 5 and Sonnet 5. She wants developers to stay on those two until she has tried whatever comes next.

Listing the two IDs in `availableModels`, the allowlist of selectable models, isn't sufficient. Under the default matching, `"claude-opus-5"` also permits versions that extend it, such as Opus 5.5. Adding `availableModelsMatch` with the value `"exact"` limits each ID entry to the version it names. In `managed-settings.json` she writes:

```json
{
  "availableModels": ["claude-opus-5", "claude-sonnet-5"],
  "availableModelsMatch": "exact"
}
```

Opus 5 and Sonnet 5 are now permitted, and no later release of either. The matching key needs Claude Code v2.1.283 or later and is ignored, with a warning, outside managed settings.